Deny Spend Limit Increase Request, a beta organization endpoint of the Claude API, can be called with curl as shown here. The request ID goes into the URL, the API key travels as a bearer token in the `Authorization` header, and the body is an empty JSON object. The `anthropic-version` header, set here to `2026-10-21`, is optional.

```bash
curl https://api.anthropic.com/v1/organizations/spend_limit_increase_requests/$SPEND_LIMIT_INCREASE_REQUEST_ID/deny \
    -H 'Content-Type: application/json' \
    -H 'anthropic-version: 2026-10-21' \
    -H "Authorization: Bearer $ANTHROPIC_API_KEY" \
    -d '{}'
```